**Q: On my Mac I exported `CURL_CA_BUNDLE` to get Claude Code installed through our company proxy. Do I do the same for the PowerShell installer on Windows?**

The Windows PowerShell installer needs a different fix. It downloads through .NET, and .NET validates TLS against the Windows certificate store. Behind a corporate proxy that performs TLS inspection, the proxy's CA certificate therefore has to be in that store. Ask your IT team to add it if it isn't there already, then run the installer:

```powershell
irm https://claude.ai/install.ps1 | iex
```

That takes care of the install download. After Claude Code is installed, set `NODE_EXTRA_CA_CERTS` to your corporate CA file so its API requests trust the proxy as well.